**Registering a webhook endpoint from C# for EFS status changes. Which property, and do I need to apply for access first?**

Usually there's no application: an organization approved to offer Enterprise Frontier Safeguards (EFS) typically doesn't need to request access to organization webhooks. They are available only on Claude Platform. In C# (and Go), put the event name in `EnabledEvents`; Java and PHP call it `enabledEvents`, and the API field is `enabled_events`:

```json
"enabled_events": ["user_profile.program_status_updated"]
```

Alternatively, subscribe the endpoint to **Program status updated** in the Claude Console. Should registration return a 403 or 404 error, follow the webhook registration fixes that Anthropic documents for those errors.